Sampling allows a Model Context Protocol (MCP) server to request LLM completions from the client. SEP-2577, created on 2026-04-14, deprecated it on grounds of adoption and complexity. Few clients supported it, although it had been available since the November 2024 specification. A correct implementation needs human-in-the-loop approval, model selection logic, attention to security considerations and, since SEP-1577, tool loop support, and that complexity contributed to the low client adoption.